# Watching background work in Claude Code from the outside

Claude Code can run sessions in the background, started with `claude --bg` or from agent view, the dashboard that `claude agents` opens. Two releases dated May 19, 2026 added ways to see what those sessions were doing without attaching to each one.

**Listing for scripts.** Version 2.1.145 added a machine-readable listing:

```bash
claude agents --json
```

The command prints live Claude sessions as JSON. Its intended consumers were scripts such as tmux-resurrect, status bars and session pickers. For people rather than scripts, the same version put the number of sessions awaiting input into the terminal tab title of `claude agents`, so an alt-tabbed window signaled that an agent needed attention.

**Tracing.** OpenTelemetry (OTEL) records work as spans. In 2.1.145, `claude_code.tool` spans gained the attributes `agent_id` and `parent_agent_id`. Trace parenting was corrected as well: spans from a background subagent began to nest beneath the Agent tool span that dispatched it.

**Hooks and the status line.** The input handed to Stop and SubagentStop hooks gained two fields in 2.1.145, `background_tasks` and `session_crons`. The JSON input of the status line began to carry GitHub repo and PR information, but only when Claude Code detected it.

**Finding a session again.** Version 2.1.144 extended `/resume` to background sessions. Those started by `claude --bg` or through agent view showed up in the same list as interactive sessions, labeled `bg`. A session resumed under 2.1.144 also held on to the model it had been running, where earlier it could pick up a `/model` choice made in some other session.